A nightly job at a book publisher asks an agent to check manuscript formatting. It was written for the agent service that Anthropic runs. Now the publisher operates that service itself, and the developer is listing what the job must change to prove who it is.

One credential takes the place of another. Self-hosted Claude Managed Agents exposes the same API as the hosted service, so the SDK and the `ant` CLI work with your server, apart from some features that exist only on the hosted service. Where the job presented a Claude API key to the hosted service, it presents the server API key to your server. Setup generates that key, and it fills the same role.

A Claude API key can still have a use in the deployment, as the inference credential that the server holds for its model calls. The nightly job doesn't need that one.